**Where loop limits are configured in the Claude Agent SDK**

Four aspects of an agent's loop can be constrained in the Claude Agent SDK: the number of turns, the cost, the depth of Claude's reasoning, and the need for approval before a tool runs. All four are configured in one place per language. A Python developer sets them as fields on `ClaudeAgentOptions`, and a TypeScript developer sets them as fields on `Options`.